A helpdesk lead writing an internal guide needs to explain where the Office add-in remembers its preferences and who is signed in. Claude for M365 keeps these in local storage, which is scoped to the browser profile. Local storage holds settings, onboarding and terms flags, and the active sign-in profile. It also holds two identifiers: a per-installation identifier and a one-way hash of the user's Entra ID object ID. Chat history can be keyed to either one.

More is stored where sensitivity label checks are on for the organization. In that case local storage also contains the IDs of the Microsoft Entra tenants linked to the organization, the IDs of the labels it blocks, and the time the add-in last checked them.